`deletion_protection` is an argument of the Terraform resource `anthropic_beta_claude_tag_slack_channel`. While it is `true`, the plan fails for each action that would destroy the channel resource. There are three such actions: running `terraform destroy`, deleting the resource block, and changing the `slack` argument, which holds Slack's own workspace and channel IDs. The resource relies on the Claude Tag API, which is in beta and limited to Claude Enterprise organizations.